**What a Claude Tag Bundle is**

A Bundle, represented in the beta Claude Tag organization API as the `BetaClaudeTagBundle` object, is a named set of access that Claude can use in a Slack channel or a Slack workspace. The access it groups comes in five kinds: connectors, Plugins, repositories, credentials, and domains. The Update Bundle endpoint of the Claude API returns this object after a successful change.